**Flexpa for Claude: one health record from many places**

Health information about one person can sit with a doctor's office and with a health insurer. Flexpa, a health data interoperability company, offers a connector in the Claude marketplace that brings these records into one place. A person who adds it to Claude can then ask questions about their care in plain language.

Authorization comes first. According to Flexpa's listing, the connector retrieves a record after the user has authorized access. It then pulls the record directly from its source and returns it as one normalized FHIR record. FHIR is the format in which the record arrives, and "normalized" means that data from different origins is put into a common form.

The listing names three kinds of origin for these records: major payers, provider organizations and health information networks. Normalization has a practical result for the user, which Flexpa states directly: the same questions work across sources. A question does not need to be reworded because the data came from a payer in one case and a provider organization in another.

Two statements in the listing set limits on that access. The first concerns direction: "Flexpa never writes to your record," so the connector retrieves information without changing it. The second concerns duration: the user can revoke access at any time after granting it.